A backend developer at a furniture retailer wants to build both a customer-facing assistant and a back-office assistant without writing memory handling, streaming and tool dispatch twice. Anthropic's GitHub repository anthropics/commerce-agents, called Claude Commerce Agents, is organized around that split. It contains a shopping agent that a business embeds in its app for customers and a merchant agent that staff use to run the back office.

The shared machinery lives in `commerce-common`, imported in Python as `commerce_common`. It holds the mechanisms both agent roles build on, with one module per mechanism. What is specific to a role sits one layer up: the role packages `shopping_agent` and `merchant_agent` add their own types, prompts, tool contracts and gates. The runtimes import both the common package and the role packages. She looks in `commerce_common` for a shared mechanism and in a role package for a prompt or gate.